Users' hooks can keep running in Code sessions of Claude Desktop on 3P after `allowManagedHooksOnly` has been deployed in the device's managed settings file. The cause is that these sessions take their settings from elsewhere and, by default, skip the device's file. The keys have to be added at that other source as well, without changing its `parentSettingsBehavior`, and the change also affects Claude Code used outside Claude Desktop, such as in a terminal. That source is either server-managed settings or the `code` settings of a Claude apps gateway.